**`claude plugin eval init` run by Claude inside a session**

`claude plugin eval init` creates a plugin's eval suite and normally either opens an authoring interview in a terminal or writes a blank template. It acts differently when Claude runs it from inside a Claude Code session. There, the command prints the interview instructions for that session to follow, and it doesn't write a template. The command requires Claude Code v2.1.269 or later.